**A new resource file the lockfile hasn't seen**

You added `environments/cloud.yaml` to a project whose other files already manage Claude API resources, so `claude-lock.json` has no entry for it. Working at a terminal, you don't have to type its path. The CLI lists resource files under the lockfile's directory that are still untracked and asks whether to add them, while bringing all tracked files in sync as well. You get this by running `ant apply` with no arguments, using `ant` CLI version 1.30.0 or later.